Testing a wedding-planning assistant, a developer ran a conversation up to roughly 90,000 input tokens and saw no summary appear, even though he had switched on automatic summarizing in his Messages API requests. He suspected a bug.

Nothing was broken. He had enabled threshold compaction (beta, header `compact-2026-01-12`), which condenses older context once input tokens reach a trigger, and his edit named no trigger:

```python
context_management={"edits": [{"type": "compact_20260112"}]}
```

With no threshold set, the Messages API starts compacting at the default of 150,000 input tokens, so a 90,000-token chat is left alone. To compact sooner, he can add a `trigger` to the edit in this Python argument. The `value` must be at least 50,000:

```python
context_management={"edits": [{
    "type": "compact_20260112",
    "trigger": {"type": "input_tokens", "value": 80000},
}]}
```